**The `external_storage_id` path parameter**

`external_storage_id` is the single path parameter of the Claude API's beta Activate External Storage method, `POST /v1/organizations/external_storage/{external_storage_id}/activate`. It is a string holding the External Storage ID, which identifies a bucket in the organization's own cloud account that Anthropic writes inference data to. The ID starts with `estrg_`, as in `estrg_01SDCCSbTxrXDpWc1phhtcfK`. One exception applies: through Claude Platform on AWS, storage whose `provider_config.type` is `aws` has its bucket ARN as its ID.